**Figma is the design tool that comes included with Anthropic's design plugin, right? And are there alternatives if my team uses something else?**

Yes, that is correct. In the design plugin of Anthropic's knowledge-work-plugins repository, Figma is the included MCP server for the `~~design tool` category. That tilde-prefixed name is the placeholder that plugin files use for whichever design tool the user connects. The plugin's connector table lists three other options for the category: Sketch, Adobe XD and Framer. Those three are named as alternatives and are not among the included servers. Any design tool with an MCP server can fill the category.